A recipe assistant has used the same system prompt for two years. Each time answers went wrong, someone added a line, and when the team switched to a newer Claude model they changed only the model name. Nobody remembers which lines were fixes for which model.

A prompt audit fits here: checking the prompt against the Claude model that the app runs now. Each model generation responds to prompts differently, so a long-lived prompt collects text written for a model that is no longer in use. The audit counts as a free win, a change that cuts spend without touching quality.

The team should audit now and repeat it whenever they change models. In Claude Code, the Claude API skill does this with one command:

```text
/claude-api prompt-audit
```